Rafael coordinates digital tools for a university research office. Staff there group their work with Claude into projects, and he would like to know which of those saw activity yesterday. Searching the Claude API beta reference, he finds two endpoints that appear to do the job.

Both belong to the organization analytics group:

```
GET /v1/organizations/analytics/apps/chat/projects
GET /v1/organizations/analytics/projects
```

The first is named Get Chat Project Usage and the second Get Project Usage. The reference gives them the same one-line description: "Get per-project activity for a given day, with cursor-based pagination." In that listing they differ in name and in path, since the first includes the `apps/chat` segments. With either one, Rafael is asking about a single day. The results come in pages linked by a cursor, a marker for where the next page starts, so a full list can take several requests.